Error codes in the Model Context Protocol (MCP) specification 2026-07-28 build on JSON-RPC 2.0. General protocol failures use the standard codes: `-32700` and `-32600` to `-32603`. JSON-RPC 2.0 also reserves `-32000` to `-32099` for implementation-defined server errors, and MCP splits that range in two. Codes `-32000` to `-32019` are the legacy sub-range, and codes `-32020` to `-32099` are reserved for the MCP specification.